The proxy config and Compose file of the MCP tunnels quickstart (Claude Platform, research preview) have the same contents on Windows as on macOS and Linux; only the way of writing them differs. PowerShell holds each file's text in a here-string, its multi-line literal. The double-quoted kind, `@"..."@`, includes `$env:TUNNEL_DOMAIN` and ends up in `config/mcp-proxy.yaml`. The single-quoted kind, `@'...'@`, ends up in `docker-compose.yaml`. Each is piped to the same cmdlet, changing only the path: `Set-Content -NoNewline -Encoding ascii -Path docker-compose.yaml` for the second.